Hassan works in VS Code on an Azure DevOps repository where the team added a project script that runs whenever the assistant issues a shell command. His branch is already on the remote. He asked for a pull request, got a review, and found his edits uncommitted.

That script is a project hook on shell commands in Claude Code. In VS Code or the Desktop app, on GitLab, Bitbucket, or Azure DevOps, such a hook can make `/ship`, the command that opens a pull request or merge request, go to the review and commit nothing when the branch is already on the remote. No `/ship didn't commit or push` message appears. Hassan pushes the branch himself.

The hook also blocks `/steward`, the command that starts a watch, meaning Claude's ongoing work on an open pull request. `/steward` stays blocked until the hook is changed.